**Q: I keep hearing about a "Recording Download Pipeline" in the Zoom plugin for Claude. What is it actually for?**

It is a use case in the general skill of the partner-built Zoom plugin, kept in the GitHub repository anthropics/knowledge-work-plugins. The document describes how to automatically download Zoom Meeting cloud recordings into storage that you control, such as Amazon S3, Google Cloud Storage (GCS), Azure Blob or another service. Two mechanisms do the work: webhooks, which deliver recording events from Zoom to your server, and the Zoom REST API, which downloads the files. The plugin gives three purposes for building such a pipeline: compliance, cost management, and integration with media workflows you already run.